Leaving `inferenceProvider` unset normally means that Claude Desktop opens in standard mode instead of third-party (3P) mode. This managed-configuration key selects the inference backend, but it is not the only key able to request third-party mode. If another key asks for it, the app does not fall back to standard mode. `bootstrapUrl`, labelled "Bootstrap config URL" in the app, is one example of such a key.